**Read-only mode needs code behind it**

Read-only mode, or any similar limit on what a Claude agent may do, is applied by the application code that runs the tools. A `role: "system"` message in the Claude API can tell Claude about the limit, and Claude treats the message as coming from the operator. That message still doesn't guarantee that Claude follows the instruction, so the tool-running code has to impose the restriction itself.